**Postmortem exercise: the spend dashboard that went blank**

*Scenario.* A platform team runs an internal dashboard that reads from the Claude Admin API and the Claude Enterprise Analytics API. An engineer changes its `anthropic-version` header to `2026-10-21`. Afterward, four panels show empty values.

*Why it happened at the upgrade and not earlier.* Anthropic preserves existing input and output parameters for any given API version. The fields that the dashboard read were stable for as long as it stayed on its earlier version. Version `2026-10-21` removed them.

*Findings by panel.*

- **Spend per person.** The per-user usage and cost reports in the Claude Enterprise Analytics API dropped `actor.email`. The replacement is `actor.email_address`.
- **Activity overview.** The activity summaries response dropped `summaries`. The panel has to read `data`.
- **Rate limits.** Organization and workspace rate-limit entries in the Admin API stopped returning `group_type`, and so did the response to setting a workspace's rate limits. `group.type` is used in all three places.
- **Keys per workspace.** API keys stopped returning `workspace_id`. The ID of a key's workspace is now in `scope.workspace_id`.

*A second bug in the first fix.* The initial Python patch assumed that every key has a workspace:

```python
workspace = key["scope"]["workspace_id"]   # fails for some keys
```

A key scoped to the organization has no `scope.workspace_id`. Keys in the default workspace do have one, because the field includes the default workspace's ID. The corrected lookup tolerates the absence:

```python
workspace = key.get("scope", {}).get("workspace_id")
```

*Follow-up.* The team adds a test fixture for an organization-scoped key and searches the codebase for the four retired field names.